**How do I verify that Claude Code is actually writing one-hour cache entries and not five-minute ones?**

Run a short non-interactive request with JSON output:

```bash
claude -p "hello" --output-format json
```

In the result, look at `usage.cache_creation`. Claude Code reports prompt cache writes there by their time to live (TTL): tokens written with the one-hour TTL appear under `ephemeral_1h_input_tokens`, and tokens written with the five-minute TTL appear under `ephemeral_5m_input_tokens`.

Non-interactive `-p` runs belong to the same bucket as interactive turns and Agent SDK turns, the main conversation bucket, so this check confirms the TTL that your main conversation's cache writes used. Requests outside that conversation, such as subagents and compaction, are in a separate bucket with its own TTL.